**Worked example: a subscription step in an MCP server**

A developer runs a Model Context Protocol (MCP) server with a paid tier and wants users to subscribe mid-session. This example follows proposal SEP-1036 (created 2025-07-22), which is Final and kept as a historical record; the current MCP specification and changelog hold the authoritative requirements.

**First idea: collect card details in a form.** Form mode elicitation gathers structured data in-band, through the MCP client. It does not fit, because financial transactions require PCI compliance and secure payment processing, and in-band collection cannot deliver those. SEP-1036 lists payment and subscription flows among its motivations for this reason.

**Second idea: treat checkout as part of MCP authorization.** That mechanism authorizes the MCP client's access to the MCP server. Checkout is a different job, in which sensitive information has to be collected from the user without passing through the client.

**Solution: URL mode elicitation.** The server asks the user to open a checkout page in a browser:

```json
{
  "jsonrpc": "2.0",
  "id": 3,
  "method": "elicitation/create",
  "params": {
    "mode": "url",
    "elicitationId": "550e8400-e29b-41d4-a716-446655440000",
    "url": "https://example.com/subscribe",
    "message": "Please complete your subscription to continue."
  }
}
```

The payment happens out of band, and the card details are never exposed to the MCP client. Handling payments is one of the sensitive uses that URL mode addresses and form mode cannot, alongside gathering credentials and third-party OAuth flows. The request does not authorize the client to the server: URL elicitation is fundamentally different from MCP authorization and applies when the server needs sensitive information or third-party authorization on the user's behalf.